Front-end engineer Dana is building a seat-picker that will appear inside AI chat applications. She expected each application to place a ready-made object on the page for her script to call, and is surprised that the standard doesn't work that way.

MCP Apps, the interactive UI extension to the Model Context Protocol (MCP), considered such a global API object, and SEP-1865 (created 2025-11-21, Final) rejected it. It requires host-specific injection, where the host is the application rendering the UI, and it doesn't work with external iframe sources.

Dana's seat-picker instead exchanges standard MCP JSON-RPC messages with the host from its iframe. A friendlier calling style is still possible, because the SEP notes that syntactic sugar may be added on the server or UI side. The current specification, not this historical record, has the authoritative requirements.